On-demand compaction, background compaction, keep-tail compaction and the tool runner compaction helper share one caveat on Amazon Bedrock. Anthropic's docs list neither Claude Fable 5.2 nor Claude Mythos 5.2 on Bedrock for any of the four. Compaction does carry beta status on Bedrock as a platform, but that status is no basis for expecting these forms to work with these two models, and a design should not count on them.